**Billing address on a Claude payment method**

The billing address associated with a payment method used for Claude must match the address that the bank has on file. Minor discrepancies are enough to trigger a card decline. A missing accent mark is one example, and a misspelled street name is another. Anthropic lists verifying the billing address among the steps to try when a card is declined on a Claude purchase.